Claude Desktop versions 4.23118.0, 5.1231.0, and 7.37095.0 are the minimums for letting Claude's Read, Grep, and Glob tools read certain plugins' install folders outside `allowedWorkspaceFolders` in Code sessions:

- **4.23118.0**: plugins turned on by a Claude Code managed-settings file
- **5.1231.0**: plugins turned on by a macOS configuration profile for Claude Code or an `HKLM` registry policy
- **7.37095.0**: plugins that a user installed from a marketplace, where `disableSideloadFlags` is `true`